**Claude voice mode: switching between text and voice**

Voice mode is the beta feature for spoken conversations with Claude, available on all plans (Free, Pro, Max, Team, and Enterprise) in Claude Mobile, Claude Desktop, and the web. It does not lock a chat into one input method. A user can move from text to voice and back within the same conversation, and the earlier context carries over, so nothing is lost in the switch. Switching helps when a chat began with typing and should continue hands-free, or when something specific such as a URL or code has to be typed midway.